**We're adopting Claude Managed Agents and I'm drawing the line between our tooling and our PHP service. If we use the `ant` CLI, what is left for application code to do?**

The recommended split has two halves. Anthropic's `ant` CLI owns the control plane, which means creating and updating agents and environments. You define those as version-controlled files and sync them with `ant apply`. Your application owns the data plane, which means creating sessions against an agent ID that you stored earlier.

In practice, a service built on the Anthropic PHP SDK calls the beta method `$client->beta->sessions->create` and passes the saved agent ID. A change to an agent's definition goes through the files and the CLI, while running sessions remains the job of your PHP code.